**Testing and documentation practices (email-agent demo)**

Testing and documentation are two best practices in the Actions Specification (v2) of the email-agent demo, a TypeScript example in the anthropics/claude-agent-sdk-demos repository. Testing applies to action handlers, the functions that execute one-click chat actions: test them thoroughly, with edge cases and with real user data. Documentation applies to parameter schemas, the JSON schemas that declare the inputs of each action template: document them clearly and include examples.